**Troubleshooting: files uploaded to the Claude Files API are still stored long after the request finished**

*Symptom.* A developer uploaded files through `/v1/files`, referenced them by `file_id` in a few Messages API requests, and later listed the workspace's files. Every upload is still present, although the conversations that used them have ended.

*Cause.* This is how the Files API is meant to behave. It follows a create-once, use-many-times approach, so a stored file outlives the request that referenced it. A file stays until one of two events occurs: someone explicitly deletes it, or it reaches its configured expiration. Finishing a Messages request is neither of those events.

*Does zero data retention change this?* No. Zero data retention (ZDR) does not cover the Files API, which is marked not eligible. The Files API is also marked not eligible for HIPAA. Both statuses attach to the `/v1/files` endpoint.

*Fix.*

1. List the files in the workspace with `GET /v1/files`.
2. Identify the `file_id` values that the application no longer references.
3. Delete those files with the Files API's delete operation. Listing and deleting are both free.
4. Make deletion part of the application's normal flow, or rely on a configured expiration, so that unused files do not accumulate toward the organization's 1 TB storage limit.

*After cleanup.* A request naming a `file_id` that doesn't exist returns a 404 with the type `not_found_error`, so remove stale identifiers from the application's own records when deleting files.